**Q: I've been using Claude in our Slack channel with tools from my own claude.ai account, and I got curious. When Claude does something with them, like creating a ticket I asked for, whose permissions is it using, and whose name ends up on it?**

Both are yours. In Claude Tag (Claude in Slack), tools you add to your own claude.ai account are called personal connectors. When Claude works on a personal-connector task in a channel, it runs with the permissions of the member who made the request, so it reaches only what your account can reach. The work is also recorded under your name. Requests from other people in the thread run with the access an admin applied to the channel instead.